**New to the Claude Agent SDK. My agent's replies come back as paragraphs, and I need to save them to a database. Did I set something up wrong?**

Nothing is wrong. Free-form text is what a Claude Agent SDK agent returns by default. That suits a chat interface where a person reads the reply, but it is a poor fit when a program has to consume the result. For your case, use structured outputs: you define the shape of the data with a JSON Schema, and the agent's final result arrives as typed data validated against it. You can pass that data directly to your database, and the same goes for application logic or UI components. If validation doesn't succeed within the retry limit, you get an error instead, so check for one before saving.